**Where are risk reviews stored, and for how long relative to the session?**

*I've run databases for years and expected a cascade delete: remove the session on self-hosted Claude Managed Agents, and everything attached to it disappears.*

There is no such cascade for risk detection reviews. They are kept in your database, and they stay there after you delete a session.

Risk detection is the feature in which Claude reviews agent sessions daily and returns findings that show what the agent did, the evidence, and a recommended fix. When you design a cleanup job, treat sessions and reviews as separate records: deleting a session leaves its review in your database.